A freelance developer edits `~/.claude.json` by hand, starts Claude Code, and finds that the edit has no effect. A message on screen begins:

```text
Two Claude Code config files exist: this run uses /home/you/.claude/.config.json, not /home/you/.claude.json.
```

Claude Code is using the first file the message names, `~/.claude/.config.json`. The name `.config.json` is an older name for `.claude.json`. Whatever is in the second file, `~/.claude.json`, isn't in effect, which is why her edit did nothing.

The message stops once one of the two files is gone. She works out which file holds her setup, stops her Claude Code processes, and moves the unwanted file out of its folder rather than deleting it. If several hosts shared her home directory, she would first update Claude Code on all of them to the version the message names or later.